One of a logistics company's dispatchers built a route-notes skill for his own use. The Owner of the company's Claude Team organization likes it, opens its entry in **Organization settings**, and looks for the control that would install it for all dispatchers. No such control appears.

Availability, the setting that makes a plugin hidden, installable, installed by default, or required in claude.ai and Cowork, covers two kinds of item on Team and Enterprise plans: plugins the organization owns and plugins from Anthropic's catalogs. An item a member created for themselves has no availability setting. Its page shows who created it, who they've shared it with, and any request to publish it. By contrast, a plugin or skill that the Owner adds for the organization goes on the **Inventory** tab or **Plugins** page, where the Owner then sets its availability.